Exporting a Zoom Contact Center flow is grouped with the flow-viewing APIs in the classic OAuth scopes reference that ships with the Zoom plugin in anthropics/knowledge-work-plugins. The same group holds listing flows, getting a single flow, listing entry points, listing a flow's entry points, and listing the flows of closures and of business hours. The scope associated with all seven calls is `contact_center_flow:read:admin`, labelled "View all contact center flow information".